Who owns an agent, which failures hurt and what is about to change are things a person knows and the code does not show, which is why the person decides and Claude only recommends during a move from subagents toward one agent loop. Anthropic's single-agent-loop skill, in anthropics/single-agent-loop-kit, turns that into four fixed stops. Claude pauses once the audit is finished, ahead of any paid run not yet covered by a check-in, once the baseline is in, and after every compared change, counted per worklist row rather than per edit.